Asked to review eval results for a code-review bot on the Claude API, a helper subagent returned twelve loose observations. The developer needed one edit she could apply and measure.

In hill-climbing, the subagent that reads train-split transcripts and proposes the next change is the analyzer, and its job should be spelled out. It finds the cases doing worst on the target metric, plus a couple doing best for contrast. It names the single behavior that most often costs the metric. It then proposes one concrete change as a unified diff, which may touch several places provided every hunk serves that behavior.

The analyzer is also given the noise floor, the score movement the eval produces by chance. If even a full fix would land inside that floor, it reports this instead of proposing a change, and the developer avoids a round decided by luck.